**Calling Get Per-User Cost with curl**

Get Per-User Cost is a legacy Claude API analytics endpoint at `GET /v1/organizations/analytics/user_cost_report` that returns cost per user, ranked by spend. It is available to organizations on a Claude Enterprise plan and requires an API key with the `read:analytics` scope. A basic call sends the key as a bearer token in the `Authorization` header and sets `starting_at`, the inclusive start of the range. New integrations should use `GET /v1/organizations/analytics/cost` instead.

```bash
curl -G https://api.anthropic.com/v1/organizations/analytics/user_cost_report \
    -H 'anthropic-version: 2026-10-21' \
    -H "Authorization: Bearer $ANTHROPIC_API_KEY" \
    -d 'starting_at=2026-09-01T00:00:00Z'
```